**Close reading: the two system prompts for parallel tool calls, compared**

Claude 4 and later models already request several tools in one response when a task benefits from them. Targeted prompting makes such parallel calls more likely on every Claude model, whether the wording goes in the system prompt or in a user message. For the system prompt on Claude 4 and later models, there is a short text and a long one.

The short text is a single sentence:

```text
For maximum efficiency, whenever you need to perform multiple independent operations, invoke all relevant tools simultaneously rather than sequentially.
```

Its condition is "independent": the instruction concerns operations that do not rely on one another.

The long text is the recommended choice if the default isn't sufficient:

```text
<use_parallel_tool_calls>
For maximum efficiency, whenever you perform multiple independent operations, invoke all relevant tools simultaneously rather than sequentially. Prioritize calling tools in parallel whenever possible. For example, when reading 3 files, run 3 tool calls in parallel to read all 3 files into context at the same time. When running multiple read-only commands like `ls` or `list_dir`, always run all of the commands in parallel. Err on the side of maximizing parallel tool calls rather than running too many tools sequentially.
</use_parallel_tool_calls>
```

Four things are added. The `<use_parallel_tool_calls>` tags enclose the whole instruction. A priority statement follows the opening sentence and ranks parallel calling first wherever it is possible. Two cases then make the rule concrete: three files mean three simultaneous calls, which brings all three into context together, and several read-only commands such as `ls` or `list_dir` always go out in parallel. The last sentence is a tie-breaker that tells Claude to lean toward more parallel calls over too many sequential ones.